Consider a summarizer built on Claude. Its developer gathers some articles, writes a script that passes each article to the app, and settles on a method for grading each summary that comes out. Those pieces (input examples, a way to run the app on every input, and a way to grade every output) together make up an eval, the thing that `/claude-api build-eval` in the `claude-api` skill constructs.